Structured outputs in the Claude Agent SDK remove the parsing work an app would otherwise do on an agent's free-form text. Consider a recipe app whose agent searches the web for recipes. With a schema defined, the app receives typed fields it can use directly in its UI:

```json
{
  "name": "Chocolate Chip Cookies",
  "prep_time_minutes": 15,
  "cook_time_minutes": 10
}
```

Without the feature, the same app would need its own code to pull out the title, turn "15 minutes" into a number, split ingredients from instructions, and cope with formatting that changes between responses.